`create_basket` is the example creation tool in SEP-2567, the sessionless Model Context Protocol (MCP) proposal created on 2026-03-11. A `tools/call` with empty arguments returns a handle, an identifier for server-held state, in both the text content and `structuredContent`:

```jsonc
// → tools/call
{ "name": "create_basket", "arguments": {} }

// ← result
{ "content": [{ "type": "text", "text": "Created basket bsk_a1b2c3" }],
  "structuredContent": { "basket_id": "bsk_a1b2c3" } }
```

The model then supplies `basket_id` as an ordinary string argument to the tools that operate on the basket:

```jsonc
// → tools/call
{ "name": "add_item",
  "arguments": { "basket_id": "bsk_a1b2c3", "sku": "shoes" } }

// → tools/call
{ "name": "checkout",
  "arguments": { "basket_id": "bsk_a1b2c3" } }
```